A non-US offer letter is reviewed for four things in place of at-will wording: a notice period that meets the statutory minimum, the written-statement particulars the jurisdiction demands, probation terms that comply with local rules, and any mandatory clauses specific to that jurisdiction. Looking for at-will language (either party may terminate without cause or notice) is reserved for US hires. Claude receives this instruction from the hiring-review skill of the employment-legal plugin in Anthropic's claude-for-legal repository.